`generated-files` is the part of Anthropic's Compliance API that covers Claude-generated files, meaning files that the assistant created via tool use. Each one is identified by `{claude_gen_file_id}`. A GET on the file's path returns its metadata, and a GET on the `/content` sub-path downloads its binary content.

```http
GET /v1/compliance/apps/chats/generated-files/{claude_gen_file_id}
GET /v1/compliance/apps/chats/generated-files/{claude_gen_file_id}/content
```